One extension on a server certificate that you issue for a Claude Enterprise MCP tunnel can be left out entirely, but has a required value once it is there. A check therefore has two steps: see whether the certificate carries the extension, and if it does, look for `serverAuth` among its values. Present without `serverAuth` fails the requirement. The extension in question is `ExtendedKeyUsage`.